The Filesystem extension for Claude, which gives Claude read and write access to local files, provides 14 tools. In the order shown on its marketplace listing, they are `read_file`, `read_text_file`, `read_media_file`, `read_multiple_files`, `write_file`, `edit_file`, `create_directory`, `list_directory`, `list_directory_with_sizes`, `directory_tree`, `move_file`, `search_files`, `get_file_info` and `list_allowed_directories`.